**The 32,000-token guideline for thinking and batch processing**

Batch processing suits Claude API requests whose thinking runs past about 32,000 tokens. At that length a request can hit timeouts and connection limits. The figure is approximate and refers to thinking tokens. Shorter thinking has a time cost too: longer response times are to be expected whenever Claude thinks.